**When a prompt appears ahead of the app**

A user who launches an MCP App from Claude's Artifacts page may see a question from Claude before any of the app's UI. Two settings can influence this: the permission setting of the conversation, and the permission on the tool marked as the global entry point, such as **Needs approval**. The question is an approval request, and because it can come first, an app's design shouldn't assume that its view is the opening screen.